**Q: How should I style my MCP app widget's background and colors so it passes review for the Claude connector directory?**

The theming row of the directory checklist in the `build-mcp-app` skill (`mcp-server-dev` plugin, anthropics/claude-plugins-official) asks for three things from a widget, which is the UI that an MCP app renders inline in chat. First, make the page background transparent:

```css
html, body { background: transparent }
```

Second, declare support for both color schemes:

```html
<meta name="color-scheme" content="light dark">
```

Third, adopt the CSS tokens supplied by the host, the application displaying your widget, via `applyHostStyleVariables`. All three belong to a single hard review criterion on the checklist, which you run through before submitting a remote MCP app to the directory.